Compliance API keys that cover every linked organization are created by a parent Owner at admin.claude.com > API keys, provided the Claude Enterprise parent organization is enrolled in Centralized Management. By contrast, a key that an Owner creates at Organization settings > API is limited to that Owner's own organization. The Compliance API serves to pull activity feed events, chat data, and file content programmatically.